A retired librarian has a Claude-made tile on her iPad that displays a daily piece of trivia. One afternoon it shows text she finds inappropriate, and she wants to flag it.

Custom widgets made with Claude for iOS, in beta on the Pro, Max, and Ultra plans, have a "Report content" option. She first needs to open the widget, and there are two routes:

1. Open the widget in Artifacts in the Claude app.
2. Or tap the widget on the Home Screen, somewhere outside its buttons.

From either starting point, she taps the three-dot menu "···" and then "Report content." If she also wants the widget to behave differently, she can ask Claude for a change in the chat where she made it.